# Moving a browser agent from the Claude API to Amazon Bedrock

Claude's browser use tool lets Claude act on webpages in a browser that your application runs. It is offered on select models through the Messages API, and Claude Managed Agents does not offer it. The model list changes with the platform, so check the model before migrating.

**Step 1: Note the model you use now.** On the Claude API, the tool works with 14 models: Claude Fable 5.2, Mythos 5.2, Fable 5.1, Mythos 5.1, Fable 5, Mythos 5, Opus 5.6, Opus 5.5, Opus 5, Opus 4.8, Sonnet 5.6, Sonnet 5.5, Sonnet 5 and Haiku 5.5. The same 14 apply on Claude Models on Google Cloud (both Anthropic managed and Google managed) and on Microsoft Foundry (hosted on Anthropic).

**Step 2: Compare it with the Amazon Bedrock list.** Amazon Bedrock supports the tool on ten models: Claude Fable 5.1, Mythos 5.1, Fable 5, Mythos 5, Opus 5.5, Opus 5, Opus 4.8, Sonnet 5.5, Sonnet 5 and Haiku 5.5. Amazon Bedrock (bedrock-runtime) is a separate platform with a different list.

**Step 3: Replace the model if it is one of the four missing ones.** Claude Fable 5.2, Mythos 5.2, Opus 5.6 and Sonnet 5.6 are absent from the Amazon Bedrock list.

**Step 4: Recheck the fixed token overhead.** Browser use follows standard tool use pricing. This entry in `tools` enables the default members, the individual tools such as `navigate` and `screenshot`:

```json
{ "type": "browser_toolset_20260801" }
```

It adds roughly 6,600 input tokens to a request for the member tool definitions and the tool use system prompt. The figure is about 6,670 on Claude Sonnet 5 and about 6,610 on every other supported model, so a switch from Sonnet 5.6 to Sonnet 5 raises it by about 60 tokens.